To learn what the exported spans of an Anthropic telemetry destination contain, a Terraform user reads a String that takes one of two values: "metadata_only" or "content". Content here refers to model prompts and responses and to tool inputs and outputs. The Anthropic Terraform provider exposes this setting as read-only, through its `anthropic_beta_telemetry_destinations` data source, under the attribute name `items.traces.content_mode`.